A contracts administrator at a construction company has a subcontract saved as a file and wonders how it gets into the review tooling in the first place. She is looking at the Definely plugin in the Claude marketplace, which is listed as structured contract review tools for legal teams. Two of its 20 tools relate to her question:

```
definely_upload_document
definely_prepare_document
```

As the names say, `definely_upload_document` is for uploading a document and `definely_prepare_document` is for preparing one. They are easy to pick out in the list because they are the only two tools whose names begin with `definely_`; the other 18 begin with `get_`, `find_` or `fetch_` and cover document structure, defined and undefined terms, cross-references, vault search, and proofing and issues. The plugin can be added to Claude from its marketplace listing.